**How a Claude Code model allowlist reaches each surface**

An administrator restricts the models that Claude Code users can select with the `availableModels` setting. This list permits the Sonnet and Haiku families:

```json
{
  "availableModels": ["sonnet", "haiku"]
}
```

Each Claude Code surface enforces whatever list arrives at it, so the practical question is which surfaces a list arrives at. There are two delivery mechanisms: server-managed settings, which come from the claude.ai admin console, and MDM or managed settings files, which are deployed to a machine. In the CLI and IDE, in local sessions of the Desktop app, and in Agent SDK and non-interactive sessions, a list from either mechanism is enforced.

Cloud sessions differ. Whether begun on the web, on mobile or from the Desktop app, they run by default on Anthropic-managed VMs, out of reach of anything deployed to a user's device. Their allowlist has to travel through server-managed settings. That route has two gaps: it is not delivered to Claude Tag sessions, nor to sessions on a self-hosted runner that uses Amazon Bedrock or Google Cloud's Agent Platform.

Cowork, the agentic-work tab in the Claude Desktop app, is a further special case. Its sessions run on Claude Code, yet by design it receives no server-managed settings. Depending on the plan, claude.ai can still apply the `availableModels` list from those settings to Cowork. A managed settings file governs a Cowork session only when the file is present where that session runs, which rules out a device-deployed file for remote Cowork sessions on Anthropic-managed VMs.

Users often notice the allowlist first in Claude Code's model pickers on claude.ai and in the Desktop app, which hide or grey out excluded models. That display is a convenience and performs no enforcement.